**Edits that can fail the preserved thinking prefix check**

The prefix check of preserved thinking in the Claude Messages API can fail when earlier content is changed. With async tools, whose calls can keep running across turns, edits that can fail it include:

- Adding or editing the wait tool entry (the tool Claude calls to wait on running calls)
- Editing a result that comes before a response with a thinking block
- After a compaction summary, dropping or editing a call that was still running at that point, or the call's latest result before it